**A 300-second window, past or future**

A request signed six minutes ago should be turned away by an Inference hooks AI security server, and so should one stamped six minutes ahead of the server's clock: the tolerance is 300 seconds each way. Inference hooks (Claude Enterprise only) send the signing time as a decimal string of Unix seconds in `webhook-timestamp`. For idempotency, the server relies on a different value, the unique identifier of the delivery. It matches the body's `request_id`, opens the payload that Anthropic signs, and arrives in the `webhook-id` header.